Kofi supports a plant biology team whose Team organization keeps **Chat and Cowork unified** off. The biologists ask whether Claude can still look up papers, reach their server, check its own results, and show proteins interactively.

With Claude Science (beta) in Cowork, all four work as they do for organizations with zero data retention for Claude Code:

- **Research sites:** An Owner turns on **Allow network egress** in **Organization settings > Capabilities**, then adds sites from **Science sites** in **Organization settings > Claude Science**. Claude can then send them data, and some can pass it on.
- **SSH:** In the desktop app, members go to **Science** and select **Add compute** under **Remote compute**.
- **Reviewer:** In a new task on version 19.56994.0 or later, members select **Review** in the side panel after Claude has used Claude Science. Auto-review doesn't run.
- **Interactive viewers:** These work in Cowork.